**`CLAUDE_CODE_AUTO_COMPACT_WINDOW` limits**

`CLAUDE_CODE_AUTO_COMPACT_WINDOW` is a Claude Code environment variable whose value is read as a number of tokens, with a minimum of 100k. A value that reads as fewer tokens is treated as 100k, and a value that isn't a usable size is ignored. Each case has its own warning:

```text
CLAUDE_CODE_AUTO_COMPACT_WINDOW="<value>" reads as <N> tokens, so Claude Code treats it as the 100k minimum
CLAUDE_CODE_AUTO_COMPACT_WINDOW="<value>" isn't a usable size, so Claude Code ignores it
```